No results layout is mandatory for a Claude app eval. The firm requirement concerns content: for every case, the complete transcript, `usage`, cost and grade must all trace back to a single model call. A project whose current format meets that condition can keep it. A project with nothing in place yet sends runner output to `.claude/hillclimb/<flow>/baseline/`, next to which later hillclimb runs create `v1/`, `v2/` and further siblings.